**List Zoom Room devices and Get device information**

List Zoom Room devices and Get device information are two device-related Zoom Rooms endpoints in the Zoom plugin's granular OAuth scopes reference, part of Anthropic's knowledge-work-plugins repository. The first is listed at both the `admin` and `master` levels. The second appears with just one scope, which is the same admin scope given for Get a device profile.

```text
List Zoom Room devices  zoom_rooms:read:list_devices:admin
                        zoom_rooms:read:list_devices:master
Get device information  zoom_rooms:read:device_profile:admin
```